**Q: I maintain a connector that people already add to Claude by URL. What would a directory listing actually change for it?**

Two things change. Listing in the Claude Connectors Directory makes your connector discoverable by other people, and it gives the connector a review label. That label is a checkmark if Anthropic has verified the connector, or **Community** if Anthropic has screened it but not reviewed it in depth.

The tools your connector exposes stay exactly as they are; listing doesn't alter them. Directory connectors and custom connectors added by URL use the same technology, and listing is optional, so people who have your URL can keep adding it as a custom connector either way.